At three in the morning Hannah's phone buzzes with a page. All she has is a short identifier, and before she touches anything she wants to know what fired, what happened around it, and whether someone has already opened an incident.

For that moment the Rootly plugin for Claude offers `alert`, which triages a Rootly alert by its short ID and is intended for use when a page comes in. Given the ID, it gathers four things: the alert record itself, the alert's event timeline, other alerts in the same group, and any incident the alert is attached to. Hannah hands it the short ID from her page and can see whether she is looking at a lone alert, one of a cluster, or part of an incident that is already underway.